**Breaking down Claude Code API usage by subsystem, fast mode and effort**

To separate requests made by user-defined subagents from others, filter for `"agent:custom"`; other subsystem values include `"repl_main_thread"` and `"compact"`, and all appear in `query_source`. Whether fast mode was on shows as `"fast"` or `"normal"` in `speed`. The effort level, one of `"low"`, `"medium"`, `"high"`, `"xhigh"` or `"max"`, is in `effort`, though requests sent with no effort level, such as those to a model lacking effort support, omit it. Claude Code puts all three attributes on its `claude_code.api_request` OpenTelemetry event.